`/v1/organizations/federation_issuers` is the Claude API path for two Federation operations, told apart by HTTP method. A POST request creates a federation issuer, and a GET request lists federation issuers.

```
POST /v1/organizations/federation_issuers
GET  /v1/organizations/federation_issuers
```

The beta organization reference names them Create Federation Issuer and List Federation Issuers. Both require an OAuth access token with the `org:admin` scope, and neither accepts an Admin API key.